**Equibles plugin for Claude: it ships with a connector pointing at mcp.equibles.com, correct?**

Correct. Under "What's included," the Claude marketplace listing for Equibles, a plugin for stock research on live market data, shows a connector that is itself named Equibles, and the address it connects to is `mcp.equibles.com`. The connector is one of two items shown there. The other is a skill with the lowercase name "equibles," whose description says to load it before the first Equibles MCP tool call in a conversation. When you look at the listing, the capitalized Equibles entry is the one that carries the `mcp.equibles.com` address.